# Briefing: Differential Accessibility and Peak Annotation After PeakVI Training

**Scope.** This briefing summarizes how the PeakVI reference in the scvi-tools skill of Anthropic's Bio-Research plugin finds differentially accessible (DA) peaks in scATAC-seq data and prepares peak coordinates for annotation.

**The test.** A trained PeakVI model compares two groups of cells with `model.differential_accessibility`. Setting `groupby='leiden'` with `group1='0'` and `group2='1'` contrasts two clusters. Setting `groupby='condition'` with `group1='treated'` and `group2='control'` contrasts two conditions.

**The significance rule.** A peak counts as significant only when two criteria both hold: the `is_da_fdr_0.05` column is true, and `lfc_mean` exceeds 1 in absolute value.

```python
da_results = model.differential_accessibility(
    groupby='leiden',
    group1='0',
    group2='1'
)
da_sig = da_results[
    (da_results['is_da_fdr_0.05']) &
    (abs(da_results['lfc_mean']) > 1)
]
```

Taking the absolute value means that strongly negative values of `lfc_mean` pass the filter along with strongly positive ones.

**Annotation.** Peaks are annotated with their nearest genes using pybedtools or a similar tool, and their names are first converted to BED format. A name such as `chr1:1000-2000` is split on ':' to separate the chromosome, then on '-' to get the start and end. The result is a pandas DataFrame with `chrom`, `start`, `end` and `peak` columns.

```python
import pandas as pd

def parse_peak_names(peak_names):
    """Parse peak names into bed format."""
    records = []
    for peak in peak_names:
        chrom, coords = peak.split(':')
        start, end = coords.split('-')
        records.append({
            'chrom': chrom,
            'start': int(start),
            'end': int(end),
            'peak': peak
        })
    return pd.DataFrame(records)

peak_bed = parse_peak_names(adata.var_names)
```